Researching how Model Context Protocol (MCP) servers came to hang up and let clients reconnect, a developer named Chen finds an older proposal, SEP-1335, linked in a team wiki and wonders whether it still stands.

SEP-1699, "Support SSE polling via server-side disconnect", created on 2025-10-22, supersedes SEP-1335 in part. The replacement is partial, so Chen should not describe SEP-1335 as wholly replaced. SEP-1699 changes the Streamable HTTP transport so that a server may close a server-sent events (SSE) connection after sending an event ID, with clients reconnecting and respecting the `retry` field. Chen updates the wiki to note the partial supersession and link SEP-1699. Because SEP-1699 is itself a Final historical record, he also points readers to the current MCP specification and its changelog for authoritative requirements.